**Why does `AnthropicAWS` care about an AWS region at all? Anthropic runs the models, so I expected the Python client to just work without one.**

The region has two jobs in the Claude Platform on AWS client. It is used to sign requests with AWS Signature Version 4 (SigV4), and it is used to build the base URL. The beta Python client `AnthropicAWS` ships with no default, so it fails with an error when it needs a region and finds none. Pass `aws_region` or export `AWS_REGION`:

```bash
export AWS_REGION='us-west-2'
```

One setup needs no region: authenticating with an API key while also supplying a base URL through the `ANTHROPIC_AWS_BASE_URL` environment variable. You need both pieces, since a key alone still leaves the base URL to be built.